An admin at a customer company writes to the makers of a smart-contract review service: "A while ago I connected our company to your product through Anthropic's site. Where can I see that connection?"

What she connected is a user profile, the record through which Anthropic distinguishes her company's Claude traffic on the review service from other customers' traffic. She linked it to her own Anthropic organization using an enrollment link. She can see it herself by logging in to Anthropic's Verification Portal at `portal.anthropic.com` and opening **Linked accounts**, where the linked user profile appears. The portal keeps a login session separate from the Claude Console and claude.ai.

Pointing her there is the right reply, since the review service can't read the answer from its side: the user profile has no field that says it is linked.